**`thinking: {type: "disabled"}` on Claude Fable 5.2**

The Messages API setting `thinking: {type: "disabled"}` turns thinking off on Claude Opus 5, which accepts it at an effort level of `high` or lower. Claude Fable 5.2 rejects it with a 400 error at any effort level, because adaptive thinking, in which the model determines when and how much to think, is always on. Remove the setting when migrating. Three adjustments follow: use lower effort levels to control token spend, revisit `max_tokens` since it covers thinking plus response text, and pick content blocks by their `type`, because `thinking` blocks come first.